The attendee join flow in the Zoom plugin's Android Join/Start Pattern has a fourth step about timing. It reads: "App subscribes to meeting status callbacks before join call returns." In other words, the Android app using Zoom's Meeting SDK should already be subscribed to meeting status callbacks by the time the join call comes back. The plugin is partner-built and lives in Anthropic's knowledge-work-plugins repository.